In an online driving-theory course, the assistant on `claude-sonnet-5-5` offers to book the exam during lesson one, long before the learner is ready. The cause is a default of the Messages API: every tool declared in `tools` is offered from the start of the conversation.

Declaring the tool with `defer_loading: true` keeps it withheld:

```json
{
  "name": "book_exam",
  "description": "Book a theory exam slot.",
  "input_schema": {"type": "object", "properties": {"date": {"type": "string"}}, "required": ["date"]},
  "defer_loading": true
}
```

After the last lesson, the app appends a system message that surfaces it:

```json
{"role": "system", "content": [
  {"type": "tool_addition", "tool": {"type": "tool_reference", "name": "book_exam"}}
]}
```

This is a mid-conversation tool change, a beta feature, and on the Claude API the request sends the `inline-tools-2026-09-15` header. If a `tool_removal` block later withdraws `book_exam`, the same `tool_addition` block offers it again. The `tools` array never changes, so the prompt cache holds.